Keanon O'Keefe, a senior product manager at the K-12 AI platform MagicSchool, described costs on both sides of moderating student messages. Flagging the wrong issues or unnecessary concerns, he said, creates noise, erodes trust, and risks missing a true concern. When incorrect alerts requiring rapid response reach designated action channels, the reputational harm goes well beyond noise. Missing a dangerous message, on the other hand, prevents a teacher or administrator from intervening quickly and appropriately.